**Is Postgres missing from Claude Code cloud sessions? My app can't connect to it.**

*I started a cloud session and my integration tests can't reach the database. I assumed I'd have to install PostgreSQL and Redis myself.*

You don't need to install either one. Claude Code cloud sessions come with PostgreSQL and Redis pre-installed on the session VM, but neither service is running by default. Your tests can't reach a database that hasn't been started, so ask Claude to start whichever service you need. For PostgreSQL, Claude runs:

```bash
service postgresql start
```

For Redis, the command is:

```bash
service redis-server start
```

A prompt such as "start PostgreSQL, then run the integration tests" covers both steps.